**Q: My bot talks to users through a send-message tool. Since switching to Claude Opus 5.6, the handler crashes on the turn after that tool runs. Where should I look?**

Look at the code that reads the text of the reply. When Claude Opus 5.6 answers through a tool, such as one that messages the user, its response to that tool's result might contain no `text` block at all. The answer already went out through the tool. A handler that assumes every Messages API response includes a `text` block can fail on that turn even though the request succeeded.

Check that the block exists before you read it, and treat its absence as a normal outcome in this flow.